`client.Beta.Sessions.Events.StreamEvents` opens the live event stream of a Claude Managed Agents session, and a Go client reconnecting mid-session calls it ahead of any history listing. Once open, the stream buffers live events. `ListAutoPaging` walks the past events in the meantime, and `stream.Next()` is not called until that walk has finished.

```go
stream := client.Beta.Sessions.Events.StreamEvents(ctx, session.ID, anthropic.BetaSessionEventStreamParams{})
defer stream.Close()

history := client.Beta.Sessions.Events.ListAutoPaging(ctx, session.ID, anthropic.BetaSessionEventListParams{})
```